Quality can slip when an engineering organization chases speed without very actively investing in quality, and one company reported avoiding that only by paying for it. Its quality metrics were staying neutral while speed improved significantly, a result that took investment in test automation and was expected to need continued investment in reliability practices. The company was Spotify, and the account came from its Chief Architect and VP of Engineering, Niklas Gustavsson, speaking with Claude Code creator Boris Cherny on Office Hours.